**Base token rates for Claude Haiku 5.5**

The rates for Claude Haiku 5.5 are quoted per million tokens (MTok) and depend on prompt length:

| Prompt length | Input | Output |
| :--- | :--- | :--- |
| Up to 100,000 tokens | $0.10 / MTok | $0.50 / MTok |
| Over 100,000 tokens | $0.50 / MTok | $2.50 / MTok |

Both prices in the second row are five times those in the first. A price shown as "from $0.10 / $0.50" refers to the tier for shorter prompts.